A maintainer preparing a fresh repository for Anthropic's Long-Horizon Coding Agent Demo asks whether the issue tracker needs anything set up in advance. It does: the workflows require three labels to exist. `agent-building` marks an issue the agent is actively working on, `agent-complete` marks one it has finished, and `tests-failed` flags that tests failed during the agent build. He can create them through the GitHub API with `gh`, replacing OWNER and REPO:

```bash
gh api repos/OWNER/REPO/labels -f name="agent-building" -f color="FBCA04" -f description="Agent is actively working on this issue"
gh api repos/OWNER/REPO/labels -f name="agent-complete" -f color="0E8A16" -f description="Agent has completed this issue"
gh api repos/OWNER/REPO/labels -f name="tests-failed" -f color="D93F0B" -f description="Tests failed during agent build"
```